**Q: I've built plenty of webhook receivers, but not for Zoom. What exactly does my endpoint have to return when Zoom sends its challenge?**

Zoom requires webhook endpoints to be validated, and the challenge arrives as an event named `endpoint.url_validation`. As the testing guide in the Zoom plugin for Claude (Anthropic's knowledge-work-plugins repository) shows, the server takes `payload.plainToken`, computes an HMAC-SHA256 of it keyed with the webhook secret, and encodes the digest as hex. It then responds with JSON containing the original `plainToken` and the hash as `encryptedToken`.

```javascript
app.post('/webhook', (req, res) => {
  if (req.body.event === 'endpoint.url_validation') {
    const hashForValidate = crypto
      .createHmac('sha256', ZOOM_WEBHOOK_SECRET)
      .update(req.body.payload.plainToken)
      .digest('hex');

    return res.json({
      plainToken: req.body.payload.plainToken,
      encryptedToken: hashForValidate
    });
  }

  // Handle actual events
  // ...
});
```

All other events fall through to your normal handling.